Two engineers at a catering company disagree about their menu-writing tests. One wants any Claude API call that returns a 429 or 529 error marked as failed. The other wants it resent immediately, as many times as it takes.

Both approaches damage the eval. Leaving these transient errors unretried produces spurious failures, which can make one variant, or one time of day, look worse than it is. The instant resend is the worse of the two: a zero-delay retry loop multiplies cost invisibly and can turn a single 429 into a torn-down batch.

The harness should retry with jittered backoff, meaning it waits between attempts and adds a random variation to each wait, and it should cap the number of attempts. Recording the attempt count on each row keeps those retries visible in the data.